A manufacturer's cluster has no access to `api.anthropic.com`, yet staff want Claude to reach the parts catalog. The engineer's shortcut is to copy in the company-wide signing authority that already issues certificates for internal sites.

That shortcut is the wrong move for an MCP tunnel in Claude Enterprise. The "Your own CA" option does suit a deployment that can't have a setup token or reach `api.anthropic.com`, but it places the certificate authority's private key inside the deployment. On Kubernetes, whoever can read the namespace's Secrets can read that key. On Docker Compose, the same goes for whoever can read `data/`.

The engineer should leave the company CA out and create a fresh one, in a new and empty directory, that serves this tunnel only. On Kubernetes, its `ca.crt` and `ca.key` then go into the `tunnel-ca` Secret.